Two weeks is the turnaround that Anthropic's case study on Zoom gives for adopting new AI models: features of the Zoom AI Companion assistant were improved within that time after new model releases. The specific model the study names as an example of this pace is Claude 3.5 Sonnet, which Zoom had in deployment no more than two weeks after it came out.